**Review comments on a draft upgrade checklist for Claude models**

A developer submitted this checklist for a team wiki on upgrading Claude API applications from earlier Claude versions:

```text
1. Targets with guides: Claude Opus 5.6, Claude Sonnet 5.6, Claude Haiku 5.5
2. To do: find one guide for Claude Fable 5.2 and another for Claude Mythos 5.2
3. If something goes wrong during the upgrade: ???
```

**Comment on line 1.** The three names and version numbers are right, but the list is incomplete. Anthropic's migration guides, which describe moving from previous Claude versions to the latest models, cover five models. Please add Claude Fable 5.2 and Claude Mythos 5.2 next to Claude Opus 5.6, Claude Sonnet 5.6 and Claude Haiku 5.5.

**Comment on line 2.** This task asks for two documents where the Claude Platform documentation has one. Claude Fable 5.2 and Claude Mythos 5.2 are handled together, under the title "Claude Fable 5.2 and Claude Mythos 5.2 migration guide". Both models can point to that single entry.

**Comment on line 3.** The placeholder has a direct answer: contact support. That route is open for any issue encountered during migration to a newer Claude model. The checklist could also mention the Claude Platform release notes, which report API updates.

The revised version reads:

```text
1. Targets with guides: Claude Fable 5.2, Claude Mythos 5.2,
   Claude Opus 5.6, Claude Sonnet 5.6, Claude Haiku 5.5
2. Claude Fable 5.2 and Claude Mythos 5.2: one combined guide
3. If something goes wrong during the upgrade: contact support
```